**What components ship with the ORTEX plugin for Claude, and what host does it connect to?**

The ORTEX plugin for Claude includes three pieces. One is a connector named Ortex, which connects to `mcp.ortex.com`. The other two are skills, called `get-started` and `ortex-short-analysis`. The `get-started` skill introduces the plugin, for instance when a user has just added ORTEX. The `ortex-short-analysis` skill is a methodology for reading short interest, short-squeeze risk, cost-to-borrow and securities-lending signals using ORTEX data.